**Q: Got "holds a record ... this version of Claude Code cannot read". I assume I just delete that entry from the JSON?**

Hand-editing is the last resort. For `installed_plugins.json holds a record under "<id>" that this version of Claude Code cannot read`, work through the options in order:

1. Update Claude Code:

   ```shell
   claude update
   ```

2. If updating isn't possible, uninstall the named plugin using the Claude Code version that wrote the record.
3. Only if neither of those helps, delete the record from `installed_plugins.json` by hand, then restart Claude Code or run `/reload-plugins` in your session.

Updating comes first in the message's options, and the record most likely came from another Claude Code version, perhaps a newer one. Until you act, your current version leaves the file unrewritten, so the record stays safe.